At a university research lab, an administrator supplies several MCP servers to all Claude Code users through the organization's `managedMcpServers` setting. One of them should stay switched off for now. He removes it from the list of permitted servers, yet it keeps appearing, and he cannot see why.

He edited the wrong setting. In Claude Code, `allowedMcpServers` governs only the MCP servers that users add themselves; it has no say over servers the organization provides through `managedMcpServers`. Leaving a managed server out of `allowedMcpServers` therefore does nothing to it. The setting that keeps a managed server off is `deniedMcpServers`. Once he lists the server there, it stays off, and `allowedMcpServers` goes on controlling only what researchers add on their own.